Ravi edits podcasts and has a Claude skill, a saved playbook for a workflow, that holds his method for writing episode show notes. He asks Claude for notes on a new episode, opens the steps Claude took, and finds no step that loads the skill.

The place to look is the top of the skill's `SKILL.md` file, the instruction file every skill needs. That top part holds the skill's name and what it does, and Claude scans this information first to decide whether or not to load and use the full skill during a conversation. The detailed instructions sit below it. Ravi can read the name and description to see whether they reflect the task he requested. If they do not, he can ask Claude to update the skill, then describe the task again and look for the loading step.